A hotel group's back-office agent operates an old reservation program through its screen and pulls room rates from an MCP server. The developer integrated the screen control long ago and wants the agent on Claude Sonnet 5.6.

Operating the program this way relies on computer use. Messages API code that uses an earlier version of the computer use tool moves to the computer use toolset as part of the migration. Separately, if the API rejects the rates MCP server, the developer renames it. Both steps hold for any starting model: Claude Sonnet 5.5, 5, 4.6, 4.5 or 4, or Claude Haiku 5.5 or 4.5.

Code from Claude Sonnet 4.5, Sonnet 4 or Claude Haiku 4.5 should also check its headers. With a computer use or browser use toolset, `fine-grained-tool-streaming-2025-05-14` returns a 400 error on Claude Sonnet 5.6.